Short replies and very long replies call for different methods when Rust code talks to the Claude API. A quick request with `.max_tokens(1024)` can simply wait for the completed message, which `client.messages().create(params)` provides. Once `max_tokens` is large, the Anthropic Rust SDK returns an error unless the reply is streamed. The method for that case, and for any program that wants events the moment they come in, is `client.messages().create_stream(params)`. The SDK is in beta, so minor releases before version 1.0 can include breaking changes.